# Seeing the old and new values after a scoped API key changes

A rename of a scoped API key, or a change to its activation state, is reported by `GET /v1/compliance/activities` in the Compliance API. The key is identified by `api_key_id`. Each object in the optional `updates` array pairs a `previous_value` string with a `current_value` string and names the changed field in `type` (`"name"`, `"activation_state"` or `"unspecified"`). The activity type is `scoped_api_key_updated`. A rename, with example names and other fields omitted:

```json
{
  "type": "scoped_api_key_updated",
  "updates": [
    {"type": "name", "previous_value": "old-name", "current_value": "new-name"}
  ]
}
```